**`computer_batch` and `browser_batch`**

`computer_batch` and `browser_batch` are two tools exposed in Anthropic's updated computer use reference implementation alongside the standard computer and browser tools. Each accepts a list of sub-actions and executes them in a single tool call. Since batch tools are a developer's own custom definitions, they stack cleanly with the standard tools. Anthropic's May 13, 2026 article, which lists them as experimental, advises keeping both kinds available and letting the model choose.